An engineering manager at a fitness app company has the admin role in her Claude Console organization. This afternoon she wants to invite several teammates from her terminal, and she needs a credential that allows it.

Inviting a member through the Admin API requires, by default in a Claude Console organization, an access token with the `org:admin` scope. The latest version of the `ant` CLI can obtain one. The commands change environment variables, so she runs them in a shell kept for administration:

```bash
ant profile list
unset ANTHROPIC_API_KEY
ant auth login --profile admin --admin
export ANTHROPIC_AUTH_TOKEN=$(ant auth print-credentials \
  --profile admin --access-token)
```

`ant profile list` marks the active profile with an asterisk, which she notes so that she can switch back later. The login uses a separate profile named `admin`. Its `--admin` flag adds `org:admin` to the scopes that a sign-in already requests. The final line exports the token.